**Q: Agent SDK agent, just for my own team, one server. Simplest hosting?**

Plain Docker. In the Claude Cookbook's guide to hosting a Python Claude Agent SDK agent (May 22, 2026), Docker is tier 1 of three, and it runs the agent's container on your own machine or on a single VM. The guide recommends it for the dev loop, for internal tools and for single-tenant use, which covers a tool that one team shares. The trade-off is that you handle the hosting work by hand: starting containers, routing requests, restarting crashed containers and persisting sessions. If you outgrow it, the same container image moves to tier 2 (Modal) or tier 3 (Kubernetes) unchanged.